Programmatic tool calling (PTC) on the Claude API lets a script written by Claude call tools and process their results inside the code execution container. The script uses normal control flow: loops, filters and branches. Only its final output returns to Claude. As a consequence, token cost under PTC scales with the final output and not with the intermediate results.